**Wouldn't a client called `GoogleCloud` be for the version of Claude that Google runs? The SDK naming seems backwards to me.**

It's the reverse of that guess. In every Anthropic SDK, `GoogleCloud` in the client name signals Claude Models on Google Cloud (Anthropic managed). The client for Claude Models on Google Cloud (Google managed) has `Vertex` in its name.

Java shows the pattern clearly: `GoogleCloudBackend` is for Anthropic managed, and `VertexBackend` is for Google managed.

Go follows the same rule with the names in all lowercase:

```go
googlecloud.NewClient()  // Anthropic managed
vertex.WithGoogleAuth()  // Google managed
```

Because of the Go spelling, a case-sensitive search for `GoogleCloud` or `Vertex` can miss Go code, so search for the lowercase forms there.